An HVAC contractor wants to know what each job won through ads really costs her.

The ad-manager skill in Anthropic's Small Business plugin gives Claude a four-step reconciliation method. Pull platform-reported results per campaign. Pull leads and closed deals with that source from the CRM (her lead and deal records) over the same dates. Show both side by side, labeled by who reported them. Then give one number to steer by, cost per closed job from the CRM, and label the platform figure as the optimistic bound.

The skill's sample report includes these lines:

```
Paid social — Spring Tune-Up
  Spend                      USD 1,840
  Platform says              34 conversions, USD 54 each
  CRM says                   19 leads tagged to it, 6 became jobs
  Cost per real job          USD 307
```

In that example, USD 307 is the number to steer by.